The Code Review Plugin is kept in Anthropic's claude-plugins-official repository on GitHub, with its README at `plugins/code-review/README.md`. It performs automated code review for pull requests, using multiple specialized agents and confidence-based scoring to filter false positives. The README names Boris Cherny as the author and lists the version as 1.0.0.